The create-viz skill in the Data Analyst plugin of Anthropic's knowledge-work-plugins repository lists four color practices among its design guidance for charts. The palette should be consistent and colorblind-friendly. Color should be used meaningfully, not decoratively. The key data point or trend should be highlighted with a contrasting color, and reference data that matters less should be greyed out.